**We have an internal MCP server behind our firewall and a few tools we wrote ourselves. Can a Claude agent in our self-hosted sandbox use them?**

Yes. With self-hosted sandboxes in Claude Managed Agents (beta), your worker can serve custom tools of your own, and those can include tools from an MCP server inside your network. The worker is the process on your infrastructure that runs the agent's tool calls and posts the results back.

For the internal MCP server, you have two routes. You can wrap it as custom tools that the worker serves, which skips the need for a tunnel. Alternatively, use an MCP tunnel, a separate feature that controls how Anthropic reaches MCP servers in your network.